**Q: I installed the `quickdesign` plugin from Anthropic's claude-plugins-community GitHub repo. When I ask for a talking-avatar ad versus a photo edit, how does Claude know which instructions to read?**

The QuickDesign CLI skill includes a decision tree that matches the type of job to a starting document. For UGC (user-generated-content style) clips, talking-avatar videos, promos, explainers and multi-segment ads, Claude opens `pipelines/ugc-video.md` first and then moves to the model card `models/seedance-2.0-r2v.md`. An image edit, such as an angle change, a state change or a composition of several products, follows a different path: Claude starts at `models/nano-banana-2.md` and continues to `references/multi-reference-pattern.md`, which covers using `@Image1`, `@Image2` and `@Image3` labels for multiple reference photos.